The `/workflows` and `/mcp` lists in Claude Code received navigation improvements in version 2.1.281. They page with PgUp/PgDn and Home/End, and they accept j/k and the mouse like other lists. Their arrow keys follow rebinds of `select:previous` and `select:next`. In `/workflows` specifically, pressing `x` stops the run that the pointer is on.